**Comparison: a JSON answer or a forced tool call in the Claude Messages API**

Both features involve a JSON schema, but they serve different needs.

| | Structured outputs | Forced tool call |
| --- | --- | --- |
| Goal | The reply itself follows a schema | Claude has to call a tool |
| Request field | `output_config.format` | `tool_choice` |
| Where to look | The last `text` block | A `tool_use` block |

**Structured outputs** fit a task such as pulling a city out of a travel request:

```json
{
  "output_config": {
    "format": {
      "type": "json_schema",
      "schema": {
        "type": "object",
        "properties": { "city": { "type": "string" } },
        "required": ["city"],
        "additionalProperties": false
      }
    }
  }
}
```

Parse the final `text` block only after confirming that `stop_reason` equals `end_turn`. Any other stop reason can leave the JSON absent or cut short.

**A forced call** fits the case where your code has to run something. Of the four `tool_choice` types, two compel a call: `any` requires one of the supplied tools, and `tool` requires the one you name. The default, `auto`, lets Claude choose, and `none` blocks tool calls. On Claude Haiku 5.5, which accepts forcing, this value produces a call to `get_weather`:

```json
{
  "tool_choice": { "type": "tool", "name": "get_weather" }
}
```

Forcing has two restrictions. Some models, Claude Opus 5.6 and Claude Sonnet 5.6 among them, return a 400 error for `any` and `tool`. Manual extended thinking (`thinking: {"type": "enabled"}`) also rules out forcing, whichever model is used. In either situation, keep `auto` and explain in the prompt when the tool should be used.